Enterprise Frontier Safeguards, abbreviated EFS and in beta, is the Claude Platform option for a workspace that needs zero data retention (ZDR) and a customer-managed encryption key (CMEK) together. EFS is ZDR, and unlike legacy zero data retention (Legacy ZDR) it accepts a key. With the key attached, Anthropic encrypts the workspace's Sealed Safety Data under it and then writes that data to the bucket you own.